**`always_ask` compared with `auto` for custom tools**

`always_ask` and `auto` are the two permission policies that Claude Managed Agents offered for custom tools on December 9, 2026. Under `always_ask`, you approve each call yourself. Under `auto`, the server checks each call. Neither policy relieves your application of its part: it must run only those custom tool calls that are allowed.